**Briefing: patient counts from the Helix GenoSphere plugin for Claude**

*Subject.* This briefing covers the clinical search and counting features of the Helix GenoSphere plugin and the limits on its answers, as its Claude marketplace listing presents them.

*What can be searched.* Users can search standardized medical vocabularies, which are shared sets of terms for medical concepts. The listing names three kinds of concept: conditions, drugs and labs.

*What can be counted.* A patient count is available for any concept, and the listing describes these counts as privacy-protected.

*How answers are protected.* The listing states: "All responses are aggregated and statistically de-identified, with small groups suppressed to protect participant privacy." The word "all" extends this treatment to every response from the plugin, patient counts included. One consequence is that a concept matching only a small group of participants is subject to suppression.

*Mode of access.* In the listing's words, the plugin is "A read-only window into population-scale genomics, no SQL required." Users retrieve results without modifying the Helix GenoSphere™ dataset, and they do not have to write SQL, the common database query language.

*Tools.* Five tools come with the plugin. Two have names that match the features covered here: `search_concepts` and `get_patient_count`. The remaining three are `get_variant_frequency`, `check_gene_availability` and `get_dataset_overview`.